`betas` is an optional argument, of type List of String, on the `anthropic_beta_organization_webhook` resource in the Anthropic Terraform provider. It lists values to send in the `anthropic-beta` header. Those values are added to two others: `webhooks-2026-10-07`, which is always sent, and whatever is set in the provider's own `betas`.